**Q: I get `session.status_idled` from a Managed Agents webhook, but the body doesn't say why the session stopped. I retrieved the session and there's no `stop_reason` there either. Where is it?**

It's in the session's events. Webhook payloads are thin by design, holding the event type and resource IDs, and they omit `stop_reason`, `outcome_evaluations` and credential secrets. The usual move is to fetch the resource, but `stop_reason` is a special case because the session object has no such field.

List the session's events, find the latest `session.status_idle` event, and read its `stop_reason`. A value of `budget_reached` means the session paused at its budget: further `user.message` events return a 400, and only changing or removing the budget resumes it.